When only one part of a visualization matters, the other parts can be hidden from view and brought back later. In Claude, a user with Claude Science added does this on a computer by selecting names in the legend of the animation, interactive chart, network, 3D view, or map. Each name hides or shows the part of the data that it labels.